**Keeping weekend hobby chats out of the work app**

During a pilot at an architecture firm, one designer asks whether he can bring in his personal claude.ai account full of recipes. The firm's admin, Leila, wants Claude Desktop on 3P (the desktop app on the firm's third-party cloud provider) to take history only from the firm's Claude Enterprise organization.

She can use the organization allowlist by setting `allowedOrganizationUuids` under `claudeAiImport`. It requires Claude Desktop 2.26454.0 or later. Import is then limited to the claude.ai organizations she lists, by sign-in only, and personal accounts are refused.

Leila should weigh the side effects first. The allowlist turns off import from a file and import from earlier local sessions, so users lose the wizard's Cowork & Code step. Automatic import of earlier third-party sessions isn't affected.